Custom compaction instructions, the `instructions` prompt on a `compact_20260112` edit in the Claude Messages API (beta `compact-2026-01-12`), pay off in proportion to how often server-side compaction fires. At low triggers, where a single question may be summarized several times, the benefit is largest. At the 200K input-token trigger in the Claude Cookbook's agentic search harness the benefit is smaller, yet the cookbook calls the instructions the cheapest insurance in the harness either way.